After weeks of watching warehouse planners work, a product manager has pages of notes and no agreed format for turning them into something engineers and approvers can use.

The format in Anthropic's forward deployed engineering (FDE) playbook is the Agent Requirement Document (ARD), which is similar to a product requirement document. According to "How Anthropic's engineers turn ideas into AI agents" (December 7, 2026), the ARD is what the discovery sessions with subject matter experts and engineers produce. It covers seven areas:

- Business problem and impact
- Current-state workflow
- Proposed agent scope
- Guardrails and human review
- Evaluation and success criteria
- Security and governance
- Roles, risks, and timeline